A restaurant owner in a dispute with a supplier has a drafted brief in hand and thinks of filing it as simply handing in paperwork. He is not a lawyer, and he wonders why the assistant pauses before that step.

The brief-section-drafter skill in the litigation-legal plugin of Anthropic's claude-for-legal repository gives Claude a warning for users whose configured Role is Non-lawyer. It says filing a brief has legal consequences and names three. The brief becomes the record. It binds the client on the arguments and facts asserted. A Rule 11 or equivalent certification attaches to the signature.

Because of those consequences, the warning goes on to ask whether he has reviewed the draft with an attorney. The skill tells Claude not to treat the draft as filing-ready unless he answers with an explicit yes.